A market-research bot written in Go has Claude search the web about competitors. Some long investigations come back unfinished, and the developer's fix was to add a user message saying "keep going".

The response's stop reason explains it. Web search is a server-side tool, one that the Claude API executes itself. In the Anthropic Go SDK, `resp.StopReason == anthropic.StopReasonPauseTurn` (the `pause_turn` stop reason) means that a server-side tool hit its iteration limit. A manual tool loop continues the turn by re-sending the history with the paused assistant response appended and no new user message:

```go
messages = append(messages, resp.ToParam())

if resp.StopReason == anthropic.StopReasonPauseTurn {
    pauses++
    if pauses > 5 {
        log.Fatal("turn still paused after 5 resumes")
    }
    continue
}
pauses = 0
```

`continue` returns to the top of the `for` loop, where `client.Messages.New` sends the updated `messages`. Once a response has a container, its ID must accompany every later request.